**I want the meeting's sound and the live speech-to-text from Zoom RTMS, nothing else. If I understand the bitmask right, that's 9?**

Correct, the value is 9. Zoom RTMS gives each media type a bitmask value, and you combine types with bitwise OR. Audio is 1 and transcript is 8, so `1 | 8` = `9`. The RTMS media-types reference in the Zoom plugin for Claude, found in the anthropics/knowledge-work-plugins repository, uses this exact pair as its example and writes it in JavaScript with named constants:

```javascript
const mediaTypes = RTMSManager.MEDIA.AUDIO | RTMSManager.MEDIA.TRANSCRIPT;  // 9
```

The PCM samples then arrive on the `audio` event and the real-time speech-to-text on the `transcript` event.